Every Safety Case goes to the customer's own team for review, and the bucket and key stay in the customer's hands, with the vendor assisting on setup. A company that reaches Claude through a vendor's coding assistant, for example, should assign people to those duties, and should know that its requests through the vendor are outside Enterprise Data Controls. This is how Enterprise Frontier Safeguards (EFS), in beta from Anthropic, works through a vendor.